# On-call runbook: self-hosted Agent Proxy failures for Claude Code runners

**Scope.** This runbook covers Claude Code self-hosted runners that register through the self-hosted Agent Proxy.

**Impact when the proxy is down.** Runners can't start, and their API calls fail. The time limit to watch is the runner's lease. Once the proxy has been down longer than that, the runner can be removed and then exits, interrupting its sessions. Unpushed work is lost for any session that resumes on another runner.

**Triage by status code.**

| Code | Where it appears | Action |
| :- | :- | :- |
| 503 | Runner exits at start; proxy `refused the connection (HTTP 503)` | Check the causes of the `proxy unavailable` error on requests through the Agent Proxy. |
| 403 | Runner exits at start; proxy `refused the connection (HTTP 403)` | See whether a device in front of the proxy refused the runner. |
| 407 | Runner exits at start; `(HTTP 407)` in an error naming the Agent Proxy | Update every copy of the proxy, confirm the runner's starting secret is current, and confirm the Agent Proxy key is for the same environment. |
| 401 | From the Anthropic API, in a program that a session started | Have the session start the program again, since one cause is a token read before the session's token refreshed. |

**Escalation.** Contact your Anthropic account team when a 407 persists after those checks. Do the same for a 403 refusal that no device in front of the proxy explains, because the organization's compliance settings may not allow the proxy.

**Caution.** The 407 error suggests opting out. Review direct registration before doing so, because it needs direct Anthropic API access that sessions can also use.